# Code review: a "fast mode" lookup table for several Claude models

A pull request adds a Python table of Claude API request fields, intended to keep thinking light across model groups.

```python
FAST_MODE = {
    "claude_4_5":  {"thinking": {"type": "adaptive"}},
    "always_on":   {"thinking": {"type": "disabled"}},
    "sonnet_5_5":  {"thinking": {"type": "between_tools"},
                    "output_config": {"effort": "max"}},
    "fallback":    {"thinking": {"type": "between_tools"}},
}
```

**`claude_4_5`: blocking.** Claude 4.5 and earlier models support only extended thinking. This row returns a 400 `invalid_request_error` saying `adaptive thinking is not supported on this model`. Use `{"type": "enabled", "budget_tokens": N}` with a token budget in place of `N`.

**`always_on`: blocking.** A model with thinking always on refuses `disabled`, and its 400 error says `"thinking.type.disabled" is not supported for this model.` Delete the `thinking` key so that adaptive thinking applies, and set effort to `low`.

**`sonnet_5_5`: half right.** The type is correct, since Claude Sonnet 5.5 rejects `disabled` and turns off up-front thinking through `between_tools`. The effort is wrong. With thinking off, `xhigh` and `max` return a 400 error that asks for `high` or below. Response handling should still expect thinking blocks, because Claude Sonnet 5.5 returns its short between-tool updates in that form.

**`fallback`: blocking.** Any model other than Claude Sonnet 5.5 answers with `"thinking.type.between_tools" is not supported for this model.` Omit the field, or choose a value that the specific model accepts.

Suggested rows:

```python
FAST_MODE = {
    "always_on":  {"output_config": {"effort": "low"}},
    "sonnet_5_5": {"thinking": {"type": "between_tools"},
                   "output_config": {"effort": "high"}},
    "fallback":   {},
}
```

The `claude_4_5` row can return once a budget is chosen.